# Decision guide: reading the result of a vendor-link application to Anthropic

A company that applied through a software vendor's link for zero data retention or Enterprise Frontier Safeguards (EFS, in beta) receives Anthropic's decision by email. The application's page in the Verification Portal, Anthropic's site for program applications, determines the next move. During review, that page also shows the expected timing of the decision and any items to answer or try again, and a company planning on EFS should be working toward the program requirements, which can take time.

Approval can bring two benefits. One is EFS, if the vendor supports it. The other is the data retention exemption, under which Covered Models (the models that require data retention) run under the vendor's Legacy zero data retention (Legacy ZDR).

| Page shows | Approved? | Next action |
| --- | --- | --- |
| **Approved**, with **Finish setup** | Yes | Finish setup. |
| **You're approved**, with **Set up organizations** | Yes, but the EFS terms aren't open to the company | For EFS, click **Contact support**. The exemption remains available where Legacy ZDR applies. |
| **Setup isn't open for this organization yet** | Yes, but this organization can't accept the terms | Click **Contact support**. |
| **Not eligible yet** | No, or the approval ended | If the page states when to reapply, wait and click **Apply again**. Otherwise click **Contact support**. |

The first two rows look alike and differ in what they permit. A company in the second row that needs only the exemption can proceed, because the exemption has no terms to accept. It tells the vendor about the approval and then asks the vendor when its requests have been moved, since the exemption takes effect at that point.